**I'd like to print a small feature report for one Claude model in Python: images, adaptive thinking, structured outputs, context management. What are the attribute paths?**

All four sit under the model's `capabilities` object from the Claude Models API, and each path ends in `.supported`. Vision goes by the name `image_input`, and adaptive thinking is nested under `thinking.types`. Because `capabilities` may be `None`, the Python SDK example below guards it first:

```python
m = client.models.retrieve("claude-opus-4-8")
if caps := m.capabilities:
    print("vision", caps.image_input.supported)
    print("adaptive thinking", caps.thinking.types.adaptive.supported)
    print("structured outputs", caps.structured_outputs.supported)
    print("context management", caps.context_management.supported)
```